`skill_id`, `message_batch_id` and similar resource-named fields identify the deleted resource in delete responses of the Anthropic TypeScript SDK. Version 1.21.0 (2026-12-14) added them and deprecated the generic `id` field on those responses. Version 1.23.0 (2026-12-18) applied the same change to Claude Tag delete responses, and version 1.24.0 (2026-12-21) extended it to more delete responses.